Expecting a sizable quality jump, a product manager at a catering-orders service asks to make the Claude Opus 4.8 (`claude-opus-4-8`) agent always seek a second model's plan before editing. The queue blends hard pricing-logic changes with trivial menu text fixes.

The mechanism is the beta advisor tool (`advisor_20260301`), in which an executor model consults an advisor model. The proposed prompt is Anthropic's Opus checkpoint block, whose "Hard rule" demands a consult before the first state-changing action.

Anthropic tested a close variant on Opus executors (the rule's carve-out for read-only commands was added after measurement). Pass rates rose roughly 7 to 10 percentage points on tasks where Opus had been under-calling. On tasks whose first action needs no planning, Opus over-called. Across a mixed workload, the net effect was roughly flat.

This queue is mixed, so the headline gain should not be assumed. Add the block only after observing skipped consults that would have helped.